A language school's developer wants on-screen captions in a Windows conversation-practice app, including the words in their original language, and wants to react when the spoken language changes or captioning hits an error.

Live transcription in the Zoom Video SDK reaches the app through five callbacks of `IZoomVideoSDKDelegate`, the SDK's event interface. The Zoom plugin for Claude (anthropics/knowledge-work-plugins) lists them in its Windows reference. One reports transcription status. Two deliver messages as an `ILiveTranscriptionMessageInfo*`: the transcription message and the original language message. The error callback receives both the spoken language and the transcript language, and the last callback fires when the spoken language changes.

```cpp
void onLiveTranscriptionStatus(ZoomVideoSDKLiveTranscriptionStatus status) override {}
void onLiveTranscriptionMsgInfoReceived(ILiveTranscriptionMessageInfo* info) override {}
void onOriginalLanguageMsgReceived(ILiveTranscriptionMessageInfo* info) override {}
void onLiveTranscriptionMsgError(ILiveTranscriptionLanguage* spokenLanguage,
                                 ILiveTranscriptionLanguage* transcriptLanguage) override {}
void onSpokenLanguageChanged(ILiveTranscriptionLanguage* spokenLanguage) override {}
```